`registry.npmjs.org` (port 443) is needed by a Claude Code self-hosted environment in two situations. The first is a session installing a plugin, which covers fetching npm-source plugin packages and installing a plugin's Node.js dependencies. The second is an MCP server launched with `npx`. Sessions that install dependencies to build or test your repositories additionally need an internal mirror of the package registries your builds use, or the registries themselves, on port 443 or the mirror's port. Self-hosted environments are in public beta for Team and Enterprise plans.